**Questions and answers on processing Zoom I420 frames**

The answers below follow the Windows raw video capture guide in the Zoom plugin for Claude. They concern frames that the Zoom Windows Meeting SDK delivers as `YUVRawDataI420` objects, each with a brightness plane (Y) and two color planes (U and V).

*Is every frame upright?* Not always, because streams may be rotated. `GetRotation()` reports 0, 90, 180 or 270 degrees. Zero is normal orientation, and the other values mean that the frame needs to be rotated before display or processing.

*Which OpenCV constant matches each angle?* The guide passes `cv::ROTATE_90_CLOCKWISE` to `cv::rotate` for 90, `cv::ROTATE_180` for 180 and `cv::ROTATE_90_COUNTERCLOCKWISE` for 270. Any other value leaves the image as it was.

*Where is the pixel at (x, y) stored?* Its brightness is at `yBuffer[y * width + x]`, since Y has full resolution. U and V are subsampled 2x2, so both are read at index `(y/2) * (width/2) + (x/2)`, in `uBuffer` and `vBuffer` respectively.

*How do those three values become RGB?* The guide uses integer arithmetic. It subtracts 16 from Y and 128 from each of U and V, applies fixed coefficients, shifts right by 8 bits, and clamps every channel to 0 through 255:

```cpp
void YUVtoRGB(unsigned char y, unsigned char u, unsigned char v, 
              unsigned char& r, unsigned char& g, unsigned char& b) {
    int c = y - 16;
    int d = u - 128;
    int e = v - 128;
    
    int red   = (298 * c + 409 * e + 128) >> 8;
    int green = (298 * c - 100 * d - 208 * e + 128) >> 8;
    int blue  = (298 * c + 516 * d + 128) >> 8;
    
    // Clamp to [0, 255]
    r = (red < 0) ? 0 : (red > 255) ? 255 : red;
    g = (green < 0) ? 0 : (green > 255) ? 255 : green;
    b = (blue < 0) ? 0 : (blue > 255) ? 255 : blue;
}
```